**A listed folder that isn't allowed on an SSH host in Claude Desktop**

When a folder on an SSH host is not allowed in Code even though it is listed, its path form may be the cause. Since Claude Desktop v3.6556.1 (2026-10-22), `allowedWorkspaceFolders` on SSH hosts has dropped entries such as `work`, `\work` on Windows, or any path containing `..`, and a dropped entry allows nothing. Full paths for the host, such as `~/work` or `C:\work`, are required. Symbolic links that are listed inside another listed folder are also dropped; replace each with the folder it points to.